Knowing that a deployment of Claude Platform resources settled correctly takes one extra command. After you sign in, install the beta Anthropic Terraform provider from the Terraform Registry with `terraform init`, preview with `terraform plan`, and create the resources with `terraform apply`. Then plan again without editing anything. If Terraform wants to alter something that you never touched, file a bug at https://github.com/anthropics/terraform-provider-anthropic/issues. The healthy outcome of that second plan is the message `No changes`.